What an organization normally wants, what it will accept instead and what should prompt escalation are the three things this playbook template captures for a contract clause. The first appears as a standard or preferred position and the last as an escalation trigger. The acceptable range or alternative is present for most clauses but not all, as this entry shows:

```markdown
### IP Ownership
- Standard position: Each party retains pre-existing IP; customer owns customer data
- Escalation trigger: Broad IP assignment clauses, work-for-hire provisions for pre-existing IP
```

The format comes from the example `legal.local.md` in Anthropic's Legal Productivity Plugin.